**Q: As I understand it, when a Claude Desktop computer moves organizations, only plugins from our gateway or bootstrap origin get reinstalled automatically. Are the GitHub marketplace ones lost?**

That limit was lifted for third-party (3P) deployments in Claude Desktop v2.42304.0 (2026-10-15). The release changed `claudeAiImport.automatic3pImport` to reinstall, without asking, the optional plugins a user had switched on from any optional `allowedPluginMarketplaces` entry, whether GitHub, git, or a URL on any host. The condition is that the entry has the same source in both the old and the new organization. Computers that had moved organizations before this version were included as well: the reinstall happened at their first launch with it.